**Webhook security practices in build-zoom-team-chat-app**

The build-zoom-team-chat-app skill, from the partner-built Zoom plugin in Anthropic's knowledge-work-plugins repository, lists five security best practices for Zoom Team Chat integrations, and two of them concern webhooks. The first item on the list says to always validate webhook signatures using the `x-zm-signature` header. The fifth says to use HTTPS, which the skill describes as "Required for production webhooks". More detail is in concepts/security.md.